Lowering effort on Claude is a real tradeoff, and the quality side can be steep. In Anthropic's tests, scores dropped by up to 34 points, depending on the task and the model, although one research agent lost 3.3 points. The benefits are faster responses and a lower bill. On long coding tasks, `medium` cost about 30% to 52% less than `high`, and `low` cost about two thirds less than `high`.